**Product spec: what users see while a research agent works**

*Problem.* Our research assistant runs long agent tasks on `claude-opus-5-6` through the Messages API. Users watch an unchanging screen and can't tell what is happening. Analysts also ask how Claude reached its conclusions. Both complaints are recognized reasons to adjust thinking, the reasoning Claude does before it answers.

*What the platform can provide.* Thinking comes back in thinking blocks. A block's `thinking` field is empty unless we ask for more, and the most it ever holds is a summary. The raw reasoning is not available as readable text, so interface copy must say "summary" and never promise a full record.

*Request shape (Python SDK).* We use adaptive thinking, where Claude scales its reasoning to the request, and ask for summaries:

```python
thinking={"type": "adaptive", "display": "summarized"}
```

*Design implications.*

- A one-fact question may produce little or no thinking, so the reasoning panel must look right when there is nothing to show.
- A hard problem may produce lengthy thinking, so the panel should collapse.
- During tool use, Claude can think again after each tool result. This is interleaved thinking, and the timeline should allow reasoning between tool steps as well as at the start.

*Out of scope.* The quick-lookup sidebar shows only answers, and its quality and cost are acceptable. It keeps the default, in which Claude thinks when needed and the response omits the text. If the sidebar later needs the same response written sooner, we will evaluate fast mode.